Reading sample code for a laundromat's machine-status assistant, a junior Go developer notices that some strings in a Claude API request are written bare while others are wrapped in a function call. She asks which style to copy.

In the Anthropic Go SDK, the field decides. A required property takes a plain value. An optional property of type `param.Opt[T]` is set through a constructor, such as `anthropic.String(string)` or `anthropic.Int(int64)`. With the example types `ExampleParams` and `Point`:

```go
p := anthropic.ExampleParams{
	ID:   "id_xxx",                // required
	Name: anthropic.String("..."), // optional
	Point: anthropic.Point{
		X: 0,                // required, serializes as 0
		Y: anthropic.Int(1), // optional, serializes as 1
	},
}
```

A tool definition, `anthropic.ToolParam`, shows the same split: `Name: "get_coordinates"` is plain, while `Description` uses `anthropic.String(...)`. Non-required fields that she leaves out aren't serialized.